Work Activity is one of six data scopes in the Find Your Great connector, which gives Claude read-only access to a user's record of work. It covers activities, projects, decisions and meetings, and it includes message content and meeting transcripts. Like the other scopes, Work Activity is something the user chooses whether to grant on the consent screen.